A receipt in real tokens and dollars closes every task, and the work before it is shared among three Claude model families: reading goes to Haiku, checking to Sonnet and building to Opus. This arrangement is how the Abo Fles plugin is described on its Claude marketplace listing, whose exact wording is "Haiku reads, Sonnet checks, Opus builds".